**I'm new to this and have only built part of the browser toolset so far. What happens when a call arrives for a tool I haven't written?**

Your code answers it with an error result. The browser use tool (`browser_toolset_20260801`) on the Claude API is a set of member tools, and your application runs all of them; nothing runs on Anthropic's side. For a member you have disabled or not yet implemented, return `is_error: true` with text that says so. Here is the reply for `javascript_exec`:

```json
{
  "type": "tool_result",
  "tool_use_id": "toolu_013h2Q55HcNwVyapSpy2s5ZG",
  "toolset_name": "browser",
  "is_error": true,
  "content": "Error: javascript_exec is not enabled in this environment."
}
```

Don't ignore the call. An unanswered member `tool_use` from an earlier turn makes the request fail with `invalid_request_error`.